# Review: a copy plan for Claude Desktop on 3P data

An administrator submitted this plan for copying a user's Claude Desktop on third-party (3P) data to a new Linux device. The old device runs version 20.24353.0.

```text
Copy: whole application-data directory, ~/Claude/, ~/.claude/
Stage: shared drive, unencrypted
Permissions: leave as copied
```

**Don't copy the whole application-data directory.** Leave out:

* `ccd-session-secrets/`, `spaces-present/*/*/link-key`, `ccd-environment-config.json`, and `cowork-enabled-cli-ops.json`, which the app creates again when needed
* `plugin-mcp-auth/` and `connectors/*/plugin-mcp/`, which hold plugin server sign-ins on Windows and Linux. The user signs in again.
* Any `host-creds-*.json` file, which an earlier version can leave behind
* Any `reset-app-data` file, which makes the app delete chats and other data at its next launch

If any were copied, quit Claude Desktop on the new device and delete them.

**Items are missing.** Add `~/.claude.json` and the folders and repositories that projects, scheduled tasks, and Code sessions use. On a legacy install, the Claude files folder is `~/Documents/Claude/`. In 20.24353.0 or later, also add any `Claude/Projects` folder that the app created inside a folder listed in `allowedWorkspaceFolders`, since it holds files added to projects. Everything goes to the same paths.

**Staging is unsafe.** The copy holds full conversations. Encrypt it, restrict access, and delete it when done. For Windows, use a tool that supports paths longer than 260 characters.

**Permissions need a step.** Make the user the owner, with read and write access. No other account gets access to the application-data directory, the Claude files folder, `~/.claude/`, or `~/.claude.json`. On Windows, SYSTEM and the Administrators group keep theirs.

**Warn the user.** Anyone who signs in to get configuration from a bootstrap server or the Enterprise Admin Console is asked for that sign-in once after the copy.